Rashid is a cloud engineer at an energy company that uses Claude Platform on AWS. He copied a colleague's API-key command for checking a trace export target, but his team works with AWS credentials.

On Claude Platform on AWS, the Retrieve a Telemetry Destination call, which reads an OpenTelemetry destination's configuration, state and most recent delivery results, goes to a regional AWS host and is signed with SigV4, AWS's request signing scheme:

```bash
curl https://aws-external-anthropic.$AWS_REGION.api.aws/v1/organizations/telemetry_destinations/$DESTINATION_ID \
    -H 'anthropic-version: 2026-10-21' \
    --aws-sigv4 "aws:amz:$AWS_REGION:aws-external-anthropic" \
    --user "$AWS_ACCESS_KEY_ID:$AWS_SECRET_ACCESS_KEY" \
    -H "x-amz-security-token: $AWS_SESSION_TOKEN" \
    -H "anthropic-workspace-id: $ANTHROPIC_AWS_WORKSPACE_ID"
```

The region appears in both the host and the signing string. The access key pair goes in `--user`, while the session token and the workspace ID each travel in a header. `DESTINATION_ID` holds the `tdst_...` ID.